**Opening Excel and PowerPoint attachments without Cowork**

A Claude for Government agency that has not made Cowork available can still have Claude open an Excel or PowerPoint attachment in a Claude Desktop conversation. Claude handles such attachment types from Chat by executing code in the sandbox, the local virtual machine on the user's device. The name for this capability is Advanced file analysis in Chat.